A marketing designer spends her afternoons jumping between a chat with Claude, her creative software and the team's project tracker, and she loses her place each time she changes browser tabs. Anthropic's upgrade to interactive connectors is aimed at that problem. Ordinary connectors give Claude access to the context held in a team's tools. Interactive connectors go further: partners can embed their apps directly in Claude. Anthropic announced the upgrade in "More ways to work with Claude: Sheets, Whiteboards, and Interactive Connectors," saying it was available starting that day and naming Adobe and Atlassian among the apps involved. Because the partner's app appears inside Claude, the designer can work in Adobe, Atlassian and other embedded apps without switching tabs.